A fresh analyzer subagent does the root-cause bucketing when `/claude-api hillclimb` stalls while tuning a Claude-powered app. It runs under the same isolation as the analyzer used in each regular round. Its input is the set of train-split cases that still fail, and its method is reading: it goes through each transcript far enough to tell what caused the failure. Each case is assigned to artifact gap, grader disagreement, harness/infra, structural or variance, and a case that fits none of them is a signal to offer a change of target.